Diego's language-exchange app already tallies Zoom Video SDK minutes on each device, but his operations team can't see those numbers because they never leave the phone. The Zoom plugin's minutes-calculation guide handles this in its client-side JavaScript `UsageTracker` class with a method called `reportUsage()`, which the guide says to use to send usage to your backend periodically.

```javascript
async reportUsage() {
  const usage = this.calculateUsage();
  await fetch('/api/usage', {
    method: 'POST',
    headers: { 'Content-Type': 'application/json' },
    body: JSON.stringify(usage)
  });
}
```

The method first calls the tracker's `calculateUsage()`, which produces `sessionDuration`, `totalParticipantMinutes` and `participantCount`, then posts that object as JSON to `/api/usage`. That path belongs to Diego's own server, not to Zoom, so his backend receives the figures there.